**A delete button, and a warning when the copy falls behind**

Marcus maintains a study-help app whose users want to clear old chats from their sidebar. He also mirrors transcripts to an external database and cannot tell when a write has been lost.

Both gaps were addressed in version 0.2.113 of the Claude Agent SDK for TypeScript. For the button, `deleteSession()` removes a session from disk or from a `SessionStore`, the type behind the alpha `sessionStore` option that mirrors transcripts externally.

For lost writes, the release added `SDKMirrorErrorMessage` to the `SDKMessage` union. It carries `subtype: 'mirror_error'` and is emitted when a `sessionStore.append()` batch fails, so Marcus can watch his message stream for that subtype. Version 0.2.119 later made failed appends retry up to 3 times with short backoff before the batch is dropped and `mirror_error` is emitted.